Marisol runs security for a regional clinic network. While preparing an internal review, she noticed that the HIPAA settings had never taken effect for the locally run Claude coding and desktop work tools, and she wanted a record showing why.

The Compliance API activity feed holds that record. `GET /v1/compliance/activities` includes the activity type `org_hipaa_claude_code_cowork_restrictions_deferred`, which means the HIPAA configuration for Claude Code (local mode) and Cowork (local mode) was left off for the organization at the time the configuration launched.

```
GET /v1/compliance/activities?activity_types[]=org_hipaa_claude_code_cowork_restrictions_deferred
```

A deferred configuration remains off until it is applied. To check whether that later happened, Marisol can query the same feed for `org_hipaa_claude_code_cowork_restrictions_enabled`, the activity recorded when the configuration is applied to those two products.